**Why an MCP tool with a bad header name disappears from `tools/list`**

If a tool annotates an argument with `x-mcp-header` and the annotation is invalid, every conforming MCP client MUST remove that tool from `tools/list`. A name like `"Bad Header"` triggers this, since a valid RFC 9110 token cannot contain a space. The MCP Inspector keeps the tool visible so you can diagnose it: the name is struck through, and the reason appears on hover. The test config `test-servers/configs/xmcpheader-modern-http.json` demonstrates this with `invalid_header_tool`, which the Tools sidebar lists under "Excluded (SEP-2243)".